**Fields of a `thinking_mismatch_allowed` entry**

`thinking_mismatch_allowed` is the `type` of an entry in a Claude API response's `input_transformations` array, which the beta header `thinking-binding-controls-2026-08-01` adds. Each entry stands for one thinking block that failed the prefix check (the comparison of `system`, `tools`, and earlier messages) and still reached Claude. That can happen on models such as Claude Opus 5.5 when `prefix_mismatch_behavior` is unset. The entry also has a `path` and a `reason`:

```json
{
  "type": "thinking_mismatch_allowed",
  "path": "messages.1.content.0",
  "reason": "prefix_binding_mismatch"
}
```